Two sister companies in a language-school group run separate Claude Enterprise organizations and copy config files between them. A developer's sync tool now fails in two different ways when it fetches a collection of plugins: one config entry gives `400`, another gives `404`.

The Plugins API distinguishes these cases by the form of the `marketplace_id`, as in `GET /v1/organizations/plugin_marketplaces/{marketplace_id}`. A value that lacks the `marketplace_` prefix returns `400`. The first entry held the name `engineering-tools` where an ID such as `marketplace_01VbNcMxZaSdFgHjKlQwErTy` belongs. A value that carries the prefix but does not resolve, or that belongs to another organization, returns `404`. The second entry was the sister company's ID.

The status alone does not separate a mistyped ID from another organization's ID. To find the right one, the tool lists `GET /v1/organizations/plugin_marketplaces` with an Enterprise Admin API key holding `read:plugins`.